**I need actual hostnames for a design doc. What does a restricted sandbox reach when package managers are allowed?**

For a `limited` Claude Managed Agents (beta) environment with `allow_package_managers` set to `true`, the hosts include:

- Python: `pypi.org`, `files.pythonhosted.org`
- Node.js: `registry.npmjs.org`, `registry.yarnpkg.com`, `nodejs.org`
- Rust: `crates.io`
- Ruby: `rubygems.org`
- PHP: `packagist.org`
- Java: `repo1.maven.org`
- apt: `archive.ubuntu.com`
- Code hosting: `github.com`, `gitlab.com`, `bitbucket.org`
- Containers: `registry-1.docker.io`, `ghcr.io`

That is a sample and not the full set, and Anthropic, which maintains the list, can change it. Note in your doc that the sandbox can send uploads such as `git push` or a package publish to these hosts as well as download from them.